Tomás is mentoring a junior engineer who must sketch, on a whiteboard, how their product will get permission to act in Zoom chat for each customer and keep that permission working over time. The junior engineer knows a login screen is involved but not what comes after it.

The Zoom plugin's Team Chat OAuth setup example, in the anthropics/knowledge-work-plugins repository, summarizes the OAuth flow for the Zoom Team Chat API in five steps:

1. Redirect the user to the Zoom authorize URL.
2. Receive a `code` at the app's redirect URL.
3. Exchange the `code` for an `access_token` and a `refresh_token`.
4. Store the tokens per user.
5. Refresh the access token when it expires.

Storage is per user because the Team Chat API performs user-level actions. The last step exists because access tokens expire, and the example refers to `token-management.md` for refresh strategy.